Ingrid's agent uses Docker in nearly every task, and she has already decided those commands should run outside the sandbox. She sees no reason for the model to ask each time. The Python Agent SDK has two routes out of the sandbox, and hers is `excludedCommands`:

```python
sandbox_settings = {
    "enabled": True,
    "excludedCommands": ["docker *"],
}
```

`excludedCommands` is a `list[str]` that defaults to `[]`. When an entry applies, it takes the call out of the sandbox automatically, with no model involvement.

The other route, `allowUnsandboxedCommands` (default `True`), works by request. The model has to set `dangerouslyDisableSandbox: True` in the tool input, and Claude Code evaluates permissions for that request. It suits commands Ingrid can't name in advance. Anything she lists in `excludedCommands` bypasses sandbox restrictions, so the list holds only commands she accepts running unsandboxed.